The example curl call to List Agents, the beta Claude Managed Agents endpoint on Amazon Bedrock, is signed with AWS SigV4. The `--aws-sigv4` option names the Region and the `bedrock` service, `--user` passes the access key ID and secret access key, and `x-amz-security-token` carries the session token. Two Anthropic headers set the API version and the beta.

```bash
curl https://bedrock.$AWS_REGION.amazonaws.com/anthropic/v1/agents \
    -H 'anthropic-version: 2026-10-21' \
    -H 'anthropic-beta: managed-agents-2026-04-01' \
    --aws-sigv4 "aws:amz:$AWS_REGION:bedrock" \
    --user "$AWS_ACCESS_KEY_ID:$AWS_SECRET_ACCESS_KEY" \
    -H "x-amz-security-token: $AWS_SESSION_TOKEN"
```